The lead of a discovery group worries that all thirty shortlisted miniproteins were chosen by the same two prediction programs that scored them. He wants an opinion from a program that played no part in the selection. Anthropic's Binder Gauntlet guide builds this in as the held-out check, step 6 of Route A (Claude Code on a GPU machine the user controls).

The check costs about half a GPU-hour. He asks Claude to refold the final panel and the controls using the structure predictor that was kept out of the design session. He also asks it to add the result to section 1 of the validation dossier, the part on binding evidence beyond the objective, as the independent check. Any design that this check disputes is then dropped from the panel.